**How much should Claude write about forecast assumptions and bull/bear cases in an initiating-coverage report?**

Each topic has its own word range in Task 5 (Report Assembly), the final step of the initiating-coverage skill in the equity-research plugin of Anthropic's financial-services repository. Detailed projection assumptions should run 2,000-3,000 words, and a comprehensive scenario analysis should run 1,500-2,000 words. The workflow also tells Claude what belongs in them. Projection assumptions need product-by-product and region-by-region detail, while the scenario analysis needs specific parameters for the Bull, Base and Bear cases. "Thin assumptions" and "Vague scenarios" both appear among the workflow's common pitfalls.